**Two reasons a pre-tool `thinking` block has no text**

When a `thinking` block in front of a tool call from Claude Sonnet 5.6 holds an empty string, nothing has necessarily gone wrong. One cause is that the request never set thinking `display`, so the Claude API applied the default for models that write progress updates (beta notes between tool calls). The other is that such blocks may be blank whichever value was chosen. Either way the interface should skip the block and display nothing. The default value responsible for the first case is `"omitted"`.